# Two Engineers Talk Through Data Handling for Managed Agents Webhooks

Priya has worked with Claude Managed Agents for a while, and Tomás is new to it. They are discussing webhooks, the beta feature that notifies an application of major state changes in agent sessions and other resources.

**Tomás:** A webhook event gives me a `type` and an `id`, not the full object. Does such a small payload get its own data handling status?

**Priya:** It doesn't. Webhooks are a sub-feature of Managed Agents, and the HIPAA status of "not eligible" reaches every Managed Agents sub-feature. Webhooks are inside that exclusion.

**Tomás:** What about zero data retention, ZDR?

**Priya:** Managed Agents isn't eligible for that either, and webhooks share the status. Think about what a session is. It's a long-running interaction held as a stateful resource, and its transcript stays in place until you delete it.

**Tomás:** So the answer is no in every setup?

**Priya:** For ZDR there is one carve-out: self-hosted Managed Agents under Legacy ZDR. Both conditions belong to it, so quote the whole phrase.

**Tomás:** Then I suppose self-hosting changes the HIPAA answer as well.

**Priya:** That's the mistake to avoid. The exception is attached to ZDR alone, and HIPAA has nothing comparable listed. All Managed Agents sub-features are simply not eligible.

**Tomás:** Which endpoints do these rules apply to?

**Priya:** Three are named as applicable: `/v1/agents`, `/v1/sessions` and `/v1/environments`. For each of them the reading is the same: not eligible for HIPAA, and not eligible for ZDR unless it's the self-hosted, Legacy ZDR case.

**Tomás:** And if I want a finished session's transcript gone?

**Priya:** Delete it. Until you do, it persists.